When the application itself deletes the summarized messages and puts the summary block first, it is following the rules of on-demand compaction, a Claude API beta that uses the `compact-2026-09-04` header. The deletion covers exactly the messages that were summarized. When instead the block sits after the messages it covers and the API takes care of dropping them, the mechanism is threshold compaction. Block position and responsibility for removal are opposite in the two.